**Claude says it created a chart, but my API response has no file ID. Where did it go?**

The file was probably saved in a location that isn't captured. With the code execution tool on the Claude API, every `bash_code_execution` call (one shell command in the sandbox) receives its own fresh, empty directory, exposed to the command as `$OUTPUT_DIR`. After the command finishes, the API collects the files sitting at the top level of that directory and lists them as `file_id` entries in the `content` list of the result. A file saved to any other path remains inside the container and produces no `file_id`. Check which path Claude wrote the chart to, and make sure it lands directly in `$OUTPUT_DIR`.